**Claude Code before and after version 2.1.284: five behaviors compared**

Version 2.1.284 of Claude Code, Anthropic's agentic coding tool, altered how sessions start and how they handle effort and model switches.

| Area | Earlier behavior | From 2.1.284 |
|---|---|---|
| Ultracode | It forced xhigh effort. | It is a separate toggle in `/effort` and stays on at any effort level. |
| `claude remote-control` in a folder not yet trusted | It exited. | It asks for workspace trust on the terminal. |
| Safety-related model switch with a pinned Opus model, on the Anthropic API | The pinned model was used. | The API picks the model to switch to for each kind of flag. |

A session pins an Opus model through `ANTHROPIC_DEFAULT_OPUS_MODEL` or `modelOverrides`. The Ultracode toggle responds to Tab or to `/effort ultracode [on|off]`. In VS Code, an on/off switch under the Effort slider took the place of the slider's Ultracode stop, and "· Ultracode" appears in the model pill whatever the effort level.

Two more changes affect how a session begins. Interactive terminal and VS Code sessions with no configured permission mode began to start in auto mode, on every plan and provider, and `permissions.defaultMode` continues to override that.

For non-interactive runs, `CLAUDE_CODE_MCP_STARTUP_WAIT_MS` set to `0` does not remove the startup wait in every case. The first turn still waits up to 2s for connecting MCP servers that are named by `--allowedTools` or by an `mcp_tool` hook.